**Worked example: a Python chat service built with the `claude-api` skill**

A developer working in Claude Code opens a file that begins with this line:

```python
import anthropic
```

Importing `anthropic`, the Anthropic Python SDK, is one of the automatic triggers for the `claude-api` skill, an Agent Skill holding current Claude API reference material. In a TypeScript or JavaScript project, an import of `@anthropic-ai/sdk` would have the same effect.

**Request 1: "Stream replies into my chat window."** The skill uses progressive disclosure, meaning that Claude loads only the documentation that fits the language, surface and task. Here that is Python, the Messages API and streaming. The streaming patterns give implementation details for chat UIs and incremental display. Material for other languages stays unloaded, which keeps context efficient.

**Request 2: "Tune prompt caching in this file."** Adding, modifying or tuning a Claude feature is a trigger too, as is changing a model reference. The caching guidance addresses prefix-stability design and breakpoint placement, and it includes a silent-invalidator audit.

**Request 3: "Summarize yesterday's tickets offline."** The skill covers offline batch processing, which runs at 50 percent cost.

**Request 4: "Let the assistant call my lookup function."** Tool use guidance supplies Python examples and the conceptual foundations of function calling, including the beta tool runner.

Along the way, Claude can draw on the skill's Python SDK docs for installation, quick start, common patterns and error handling. Current model IDs, context window sizes, pricing and a guide to common integration pitfalls are available as well.

**Request 5: "My code edits earlier turns, and it invalidates `thinking` blocks."** The developer runs the subcommand that finds, measures and fixes such history edits:

```text
/claude-api preserved-thinking-migration
```